A batch queue at a mobile-app agency pauses low-priority jobs over long weekends. One of them reads through the messages of a local Claude session, saving its place on Friday afternoon and resuming on Tuesday, and the saved place no longer works.

The job uses the Compliance API's local session messages endpoint, which pages with tokens: each response returns `next_page`, and the client sends it as `page`. One pass through the pages is called a walk, and a walk's `page` tokens expire 24 hours after its first page. The clock starts at that first page, not at the latest one fetched.

The developer records when each walk began. Within 24 hours, the job finishes or resumes with its saved token. Past that window, it restarts without the `page` parameter and reads until `next_page` is `null`.